**Design note: three moments in a background compaction loop (Python SDK)**

A conversation loop that uses background compaction, the Claude API beta that summarizes history without making the conversation wait, needs two pieces of state beyond its `history` list. One is `pending`, a `Future` for the compaction request or `None`. The other is `sent`, the number of messages that request contained. The loop touches them when deciding, starting and swapping.

*Deciding.* After each reply, size is measured as `response.usage.input_tokens + response.usage.output_tokens`. The reply belongs in the total, as the following request will send it. That figure is compared with a threshold near the real input budget, and compaction starts only if `pending is None` as well.

*Starting.* No special client is involved; the language's standard concurrency tool does the work. With `client = anthropic.Anthropic()`, `executor = ThreadPoolExecutor(max_workers=1)` and `SYSTEM` as the conversation's system prompt:

```python
sent = len(history)
pending = executor.submit(
    client.beta.messages.create,
    model="claude-opus-5-6",
    max_tokens=16000,
    system=SYSTEM,
    betas=["compact-2026-09-04"],
    messages=history.copy(),
    compaction={"type": "summarize"},
)
```

The request gets a copy, while the loop goes straight to the next turn and keeps appending to the original.

*Swapping.* Each turn opens by checking `pending.done()`. If the request has completed, the swap precedes that turn's own request:

```python
summary = pending.result()
if summary.stop_reason == "compaction":
    history[:sent] = [{"role": "assistant", "content": summary.content}]
pending = None
```

The ordinary compaction loop overwrites the entire history at this point. Here the slice `[:sent]` limits the replacement to the messages that were summarized, counted from the front, and everything newer stays behind the block.